**Q: We rotate our encryption keys periodically. My plan for our Anthropic Workspaces is to create a new key each time and point `external_key_id` at it. That should work, shouldn't it?**

It won't. A Workspace's `external_key_id`, the ID of its customer-managed encryption key (CMEK) configuration, is write-once: after a key is attached to a Workspace, it cannot be detached or replaced. Rotation happens on the cloud side instead. You rotate the underlying key in your cloud KMS, which rotates the key material, and the `external_key_id` stays the same. The value that the Anthropic Terraform provider's `anthropic_workspaces` data source reports for that Workspace is therefore identical before and after a rotation.